A computer science lecturer demonstrates Claude Code on a projector. She likes to scroll back through the conversation with her terminal's ordinary scrolling, the way she does with any other command's output, and the fullscreen display doesn't suit that habit.

Claude Code 2.1.132 added an environment variable that opts out of the fullscreen alternate-screen renderer and keeps the conversation in the terminal's native scrollback:

```bash
CLAUDE_CODE_DISABLE_ALTERNATE_SCREEN=1 claude
```

With the variable set to `1`, the exchange stays in the history her terminal already keeps. Before choosing, she can weigh what the fullscreen renderer offers. The same release updated the `/tui fullscreen` startup banner to describe additional renderer benefits: lower memory usage, mouse support and auto-copy on select.